Sending several chat messages from one builder is allowed in the Zoom Meeting SDK, but the Windows chat example of the partner-built Zoom plugin warns that the builder should be reset between them. Wiping every property is the job of `Clear()`, the call to make between messages. Removing all styles is done by a separate method, `ClearStyles()`. Turning the configured settings into an `IChatMsgInfo` message object is done by `Build()`. The three methods belong to `IChatMsgInfoBuilder`.

```cpp
builder->Clear();
builder->SetContent(message);
builder->SetReceiver(0);
builder->SetMessageType(SDKChatMessageType_To_All);
IChatMsgInfo* msgInfo = builder->Build();
```